**Q: Road trip planner quickstart: how do messages go out, and how does the reply get back to the browser?**

Sending and receiving take separate routes. In this Claude Managed Agents demo from anthropics/claude-quickstarts, the browser sends a message with `POST /api/chat`, which calls `sessions.events.send(user.message)` to add it to the session.

For the reply, the browser opens one EventSource to `GET /api/stream`. That route, implemented in `src/app/api/stream/route.ts`, is a thin SSE proxy to the session's event stream with two preview types requested:

```
GET /v1/sessions/{id}/events/stream?event_deltas[]=agent.message&event_deltas[]=agent.thinking
```

The `agent.message` previews deliver the reply token by token, and the `agent.thinking` previews signal that extended thinking has started. The proxy keeps the API key out of the browser.